**Does the Plugins API only show marketplaces the organization owns? I need members' personal ones in an inventory too.**

Personal marketplaces are included. For a Claude Enterprise organization, `GET /v1/organizations/plugin_marketplaces` returns both the organization's marketplaces and the personal marketplaces of its members, newest first (`created_at` descending). To see only one kind, filter with `owner_type`: `user` for personal marketplaces, `organization` for the organization's own. A second filter, `source`, narrows the list by where the content comes from; a marketplace's `source` is `manual`, `github`, `gitlab`, or `public_git`. The `limit` parameter accepts any value from 1 to 1,000.

Call it with an Enterprise Admin API key that holds the `read:plugins` scope. The Plugins API is unavailable to Claude Platform (Claude Console) organizations and to organizations with HIPAA readiness enabled.